**Walking through every page of files on the Claude API**

To read a file listing that spans several pages, a client of the Claude API repeats its call to List Files (`GET /v1/files`) and hands back a cursor each time. The cursor is opaque and begins with `page_`. Each response delivers it in `next_page`, and the client sends it on the next request as `?page=`. A null value in `next_page` signals that the results are exhausted and the loop can stop. Cursor paging does not apply to requests that use `ids[]`, since `page` and `ids[]` cannot be sent together.

```bash
curl "https://api.anthropic.com/v1/files?page=$CURSOR" \
    -H 'anthropic-version: 2026-10-21' \
    -H "Authorization: Bearer $ANTHROPIC_API_KEY"
```